**Retrospective: a Claude API latency search that had to be redone**

This is an illustrative account of a team that compared many latency changes to a Claude API workload on its eval and could not defend the winner. Each entry gives what happened and what a measured latency search requires.

**The rules came late.** The team chose its criteria while looking at results. The plan and decision rules belong in the report file before the first comparison, and each stage's results are recorded before the next stage's are read. A rule may change later, provided the reason is written beside it.

**Nobody had defined the target.** One pass came in under the latency target and another over it, and an argument followed. "Meets the target" needs a definition in advance, for example that the point estimate is under the target in every pass.

**The quick first pass was improvised.** Its subset of tasks and the margin under the quality bar that drops a configuration (a combination of model, effort and thinking) are fixed beforehand, under the rule on differences in seconds. The quality noise, measured between two baseline runs, plus a few points is one example margin.

**A near miss was discarded.** Its point estimate sat within the noise of the quality bar, so it was owed another pass, exactly as a near success would be. Had it stayed inside the noise, the report would have said undecided.

**Concurrency drifted between stages.** Total concurrency stays fixed for the whole search. The exception is when concurrency or items per request is the lever, and then the whole job is timed at production's concurrency.